**Q: I assumed I could add and remove Slack workspaces for Claude Tag from Rust, the same way I do with Slack channels. What's the create call?**

There isn't one. In the Anthropic Rust SDK, the beta resource `client.beta().organization().claude_tag().slack_workspaces()` exposes exactly three methods: `retrieve`, `update` and `list`. Neither `create` nor `delete` exists on it, so your Rust code can read, modify and enumerate Claude Tag Slack workspaces but cannot add or remove them through this resource. The mix-up is understandable, because the neighbouring `client.beta().organization().claude_tag().slack_channels()` does have all five methods: `create`, `retrieve`, `update`, `list` and `delete`.